`promptSuggestion()` is a method on `Query` in the Claude Agent SDK for TypeScript. It requests prompt suggestions that are based on the current conversation context. Version 0.2.47 added the method, in the same release that put a `tool_use_id` field on `task_notification` events. It is called on the `Query` object:

```ts
promptSuggestion()
```